An organization adopting the Model Context Protocol (MCP) may already run middleware, data platforms and agent orchestration layers, and needs to know how the protocol integrates with them. Defining that fit within the wider enterprise architecture is part of what the MCP Enterprise Interest Group (Enterprise IG) covers, under the topic named MCP in Enterprise Architecture.